Outer mTLS and inner TLS are separate layers in an MCP tunnel on Claude Platform (research preview), the link to your private Model Context Protocol (MCP) servers.

| Layer | Endpoints | Stops |
| --- | --- | --- |
| Outer mTLS, with IP validation | Anthropic and the transport provider | Unauthorized clients reaching the tunnel |
| Inner TLS | Anthropic's back end and your proxy | Payload inspection by the transport provider or any network intermediary |

The transport provider is Cloudflare, and the proxy is Anthropic's routing component running in your network.